**Our template is fussy. Am I right that deck-refresh leaves fonts and table styling alone when it swaps numbers?**

Yes, that is what the skill instructs. In Phase 4 of deck-refresh, from the pitch-agent plugin in Anthropic's financial-services repository, Claude is told to make the smallest edit that accomplishes each change. For text in a shape, the value changes while font, size, color and bold state stay exactly as they were. The skill's example is that a 14pt navy bold `$485M` becomes a 14pt navy bold `$512M` in the same sentence. For a table, Claude changes the cell and leaves the table alone. It reformats nothing it didn't need to touch, because the deck is the source of truth for formatting.